**How to write a skill for a Claude Cowork plugin**

The create-cowork-plugin skill, part of the cowork-plugin-management plugin in Anthropic's knowledge-work-plugins GitHub repository, guides users through building a new plugin for Claude Cowork. A plugin is a self-contained directory that extends Claude with skills, agents, hooks and MCP server integrations. A skill is a subdirectory holding a `SKILL.md` file, and it gives Claude specialized knowledge or a user-initiated action. Following the best practices in create-cowork-plugin, an author writes one in four steps.

1. **Decide who the reader is.** The body of a skill is addressed to Claude. Write it as instructions for Claude to follow, not as documentation for the user to read.

2. **Lead with the verb.** Instructions take the imperative form. The skill's own example is "Parse the config file," which it prefers to "You should parse the config file".

3. **Split the material by depth.** This practice is called progressive disclosure. Core knowledge stays in `SKILL.md`, detailed reference material moves to `references/`, and working examples go in `examples/`. The implementation guidelines ask for a lean `SKILL.md` body of under 3,000 words.

4. **Put users' words in the description.** A skill's description should contain the specific phrases that users would say. The create-cowork-plugin skill does this in its own frontmatter, which reads in part:

```
Use when users want to create a plugin, build a plugin, make a new plugin, develop a plugin, scaffold a plugin, start a plugin from scratch, or design a plugin.
```

If the plugin also defines agents, which handle autonomous multi-step tasks, their descriptions follow a parallel rule: each should include `<example>` blocks that show the conditions that trigger the agent.